The example prompt in Claude Academy's "Build a custom bucket list" use case has four parts. Its concept is browsing life experiences as if in a high-end boutique. Its design standard is a world-class iOS app with curated typography, spacing and hierarchy. Its required features are experiences by category, saving to "My List", toggles between browsing and viewing saved items, and satisfying interactions when selecting items. Finally, it tells Claude to populate the app with beautiful life experiences and to add some fun surprises.